**`requires_action` is not a full stop**

`requires_action` appears on an idle event when tool calls wait on the client in Claude Managed Agents (beta). With async tools, which let the agent work while calls are open, it doesn't freeze things until every call has an answer. The thread can go `running` after only some of your answers, or with no input from you. Messages don't need to be delayed either: send them while calls are open.